A developer times requests from her laptop and gets different seconds from those logged for the Claude Cookbooks latency cookbook. She opens `results/sweep.jsonl` to see what was measured.

The file has one line per attempt that counts. Each line records the setting (with `caching` equal to `"on"` throughout), the task, the task's token and seconds totals, and for every model call its seconds, its output and thinking tokens, and `call_first_token_secs`, the time to the call's first token with thinking included.

Those timings explain her gap. They are the service's own timing of each request, minus the time it waited on a step that only the authors' test harness adds, plus a fixed 0.13 seconds a call standing in for the network. Timings from her own client will differ according to her network.